**Can I trust tool input that parsed without an error?**

*I turned on `eager_input_streaming` for my tools in a manual streaming loop with the Anthropic Python SDK. The API checks tool arguments for me, so if nothing raised, I can just run the tool, right?*

Not with that setting. Eager input streaming sends a tool's input as it is generated, and once it is enabled the Claude API server no longer validates the input. On the client side, the Python SDK uses a tolerant parser, which can return a silently truncated object when the JSON is malformed. No exception warns you in that case, since only JSON that it cannot parse at all raises `ValueError`.

Validate the parsed input before running the tool. For a `write_file` tool whose schema requires the strings `path` and `contents`, confirm that both are present and are strings.